A contractor adding a meeting panel to a museum's events page sees "Cannot read property of null" the moment the page tries to start up. His code looked like this:

```javascript
await client.init({
  zoomAppRoot: document.getElementById('meeting'), // Might be null
});
```

In the Component View of the Zoom Meeting SDK Web, `zoomAppRoot` is the container element for the meeting. This error means the container is not ready, so the lookup can return null. For React, the troubleshooting guide in the partner-built Zoom plugin attaches a `useRef` to the container div and calls `client.init()` inside `useEffect`, once the ref is set:

```javascript
const containerRef = useRef<HTMLDivElement>(null);

useEffect(() => {
  if (containerRef.current) {
    client.init({ zoomAppRoot: containerRef.current });
  }
}, []);

return <div ref={containerRef} />;
```